**Exercise: who can do what on the Security posture page?**

An organization has Security posture available in claude.ai, which is the precondition for any role to open the page. From there, a member's role decides four abilities: seeing the page, attesting, clearing an attestation, and turning the page off and on. Work out the abilities of each member below.

- **Ines:** role type **Custom**; one custom role has **Can view** in its **Security posture** row, another has **Can manage**.
- **Kofi:** role type **Custom**; one custom role has **Owner access**, another has **Can view**.
- **Mei:** role type **Admin**; her group is assigned a custom role with **Can manage**.
- **Lars:** an Owner of the parent organization, with no qualifying role in this one.
- **Dana:** role type **Custom**; her only custom role has **Can view**.

**Answers**

*Ines* can see, attest and clear, but cannot turn the page off or on. When several sources fit, the first in the order Owner-level access, **Can manage**, **Can view** applies, so **Can manage** decides.

*Kofi* has all four abilities. **Owner access** in a custom role ranks with **Owner** and **Primary owner**, ahead of his **Can view** setting.

*Mei* gets nothing from the custom role. Such roles grant page access only when the Members page lists the role type as **Custom**, which rules out **Admin** and **User**.

*Lars* cannot see the page. A role held in the parent organization does not count, and a member with no source of access sees nothing.

*Dana* can see the page and do nothing more on it.